**Messaging a remote Claude Code session first**

Until August 8, 2026, reaching one of your Remote Control sessions on another machine meant waiting for it to write to you and then replying. Claude Code 2.1.225 let you open the exchange yourself, addressing the session by name; `ListAgents` lists these sessions as `name [ref]`. If you have confirmed a Remote Control recipient and its list can't be checked, a local session with the same name doesn't take its place. The tool that sends these messages is `SendMessage`.